**The three settings of `allowed_callers`**

In a Claude API tool definition, `allowed_callers` takes one of three arrays. Their effect on a model that supports programmatic tool calling (calling tools from code in a code execution container), such as `claude-opus-5-6`, is as follows:

| Value | Effect |
|---|---|
| `["direct"]` | Claude is guided to call the tool directly. This is the default when the field is omitted. |
| `["code_execution_20260120"]` | Claude is guided to call the tool only from within code execution. |
| `["direct", "code_execution_20260120"]` | Claude may call the tool directly or from within code execution. |

The values guide Claude and do not form a hard API-level block on direct calls.